An office manager at an architecture studio hears that Claude is reorganizing its add-ons and starts writing down everything she has installed, planning to set it all up again afterward.

She can skip that chore. When an account moves to Claude's unified Plugins page, which replaces the separate Skills, Connectors, and Plugins tabs, existing connectors, skills, and plugins stay installed and keep working. Most users and most organizations don't need to do anything.

One exception is worth raising with her admin. On Team and Enterprise plans where Skills are disabled for the organization, plugins are blocked in the Claude Desktop app starting November 30, 2026, unless Skills are turned on before then. If her studio already has Skills enabled, no action is required.